**Questions and Answers: The Databricks Plugin for Claude**

**What is the Databricks plugin?**
It is a plugin in the Claude plugin marketplace that supplies skills for working with Databricks.

**Which parts of Databricks does it say it covers?**
According to its marketplace description, the skills extend to Lakebase, Model Serving, Lakeflow Jobs, Spark Declarative Pipelines, Apps and the CLI. Declarative Automation Bundles, known as DABs, are included too, as is migration from classic to serverless.

**Why is there a dedicated skill for dashboards?**
The description of `databricks-aibi-dashboards`, the skill that creates Databricks AI/BI dashboards, gives the reason: Databricks dashboards have a unique JSON structure. On that basis it says the skill must be used whenever a Lakeview dashboard is created, updated or deployed. It adds, flagged as critical, that every SQL query must be tested.

**How does that differ from the skill for apps?**
The `databricks-apps` skill builds on the Databricks Apps platform and is intended for data apps, analytics tools and custom interactive visualizations. Its description treats a plain "create a dashboard" request as meaning a managed AI/BI (Lakeview) dashboard.

**Does the plugin have a way to check a Databricks connection?**
Yes. The `/doctor` command runs a read-only health check covering the CLI, profiles and auth validity, with validity tested by a single API call. Compute and recent job failures are also checked when `full` is passed.